MIT is the license that covers Anthropic's Claude Code Security Reviewer, and its details are kept in a file named `LICENSE`. Anyone checking the licensing of this security review GitHub Action, which comments on pull requests with its findings, will find the MIT License stated at the end of the README in anthropics/claude-code-security-review.